A key published by one issuer should never verify a token naming a different issuer, and selecting the key set by the token's `iss` claim ensures this. The keys come from the `jwks_uri` listed in each accepted issuer's discovery document, found at `<issuer>/.well-known/openid-configuration`. Unless configured otherwise, `https://identity.anthropic.com/agents` is the sole accepted issuer, and ES256 is the only algorithm allowed. This is the signature check that the Claude Tag sample gateway, `anthropics/claude-tag-wif-gateway-sample`, applies to incoming tokens.